**Q: I'm a clinical researcher and have never used an AI tool. Is AI Fluency for Scientists only for computational people who already know this stuff?**

No. Claude Academy's AI Fluency for Scientists (beta) course is meant for working scientists in the life sciences, and it names three kinds: bench, computational and clinical. A clinical researcher is squarely in the intended audience, alongside people who run experiments at the bench and people who work computationally. The course also states that no AI experience is needed, so you can start it without having used Claude or any other AI tool before.